**I'm writing a parser for the Get Connector response. Which top-level fields should I plan for?**

The example 200 response of `GET /v1/organizations/connectors/{connector_id}` has these fields: `id`, `created_at`, `created_by`, `directory_connector`, `enabled`, `installation_source`, `managed_auth`, `name`, `tool_policies`, `type`, `updated_at`, `updated_by` and `url`. The `tool_policies` field is an array, and each entry pairs a `tool_name` with a `max_permission`:

```json
"tool_policies": [
  {
    "max_permission": "allow",
    "tool_name": "tool_name"
  }
]
```

The object describes a remote MCP server the organization has added. Get Connector belongs to the Claude API's beta Connectors API, which is available to Claude Enterprise organizations only and needs `anthropic-beta: ce-connectors-2026-09-16`.